One Claude Desktop setting served by the Claude apps gateway is misread by outdated clients: an app release that predates the newer value treats it as `disabled`. For that reason, roll out a supporting Claude Desktop to all members before adding it to a policy's `desktop` block, and make sure the gateway server runs Claude Code v2.1.281 or later. The setting in question is the `microsoftAuthBroker` key with the value `required`.